**Briefing: real history and invented history in anthropics/oncall-kit**

*What the kit is.* Anthropic's On-Call Kit places Claude in an incident channel. When an alert fires, Claude investigates and posts a first-pass diagnosis with a link behind every claim. A human decides what to do, and Claude then watches the fix land and writes down what was learned. The README marks the repository as a reference implementation that is not maintained and is not accepting contributions.

*Where a team's real incidents come in.* The kit includes a guided setup that drafts playbooks from the adopting team's own incident history, such as its past alert threads, so the team does not write them from scratch. The kit's instructions to Claude take the form of skills, which are markdown files that each describe one job, such as triaging an alert or writing a handoff. Teams review and change skills like code.

*What the test fixtures hold.* The repository also includes a test-fixture corpus of incident threads. An example is `test-fixtures/corpus/threads/INC-2048.md`, whose title line carries the explicit label "FICTIONAL — test fixture". It is dated 2026-07-04 and shows a `runner-orphans` alert, orphaned agents piling up after a spot reclaim, and a merged patch, with the last message reporting that the fix is being monitored. All of this was invented; the file records no actual incident.

*How to describe it.* An accurate reference calls INC-2048 a made-up alert thread from the On-Call Kit's test fixtures. Presenting its date, its alert or its responder, Dan Kovac, as parts of a real outage would contradict the label in the file's own heading.